**We've run AfterShip for years and I'm cautious about letting an assistant change records. Am I right that Claude needs my go-ahead before it changes anything through the AfterShip Post-Purchase plugin?**

You are right. The plugin's marketplace listing says that Claude takes these actions with your confirmation. Once you confirm, Claude can correct shipment records, retrack stalled parcels, mark a final delivery status, and move returns through approval, receiving, and resolution. The listing describes a further limit as well: the actions are "always scoped to your organization and your own AfterShip role." By that description, what Claude does through the AfterShip Post-Purchase plugin is bounded by your organization and by the role that you yourself hold in AfterShip.